**How to run a web research agent with the Python Claude Agent SDK**

These steps follow the Claude Cookbook guide "The one-liner research agent", published September 12, 2025. They assume comfort with Python's async/await.

1. Install the two dependencies:

```
pip install -U claude-agent-sdk python-dotenv
```

2. Put your key in a `.env` file:

```
ANTHROPIC_API_KEY=your_key_here
```

3. Load the environment and choose the model:

```python
from dotenv import load_dotenv
load_dotenv()
MODEL = "claude-opus-5-5"
```

4. Call `query()` with a research prompt and loop over the messages it yields:

```python
from claude_agent_sdk import ClaudeAgentOptions, query

messages = []
async for msg in query(
    prompt="Research the latest trends in AI agents and give me a brief summary with citation links.",
    options=ClaudeAgentOptions(model=MODEL, allowed_tools=["WebSearch"], setting_sources=[]),
):
    messages.append(msg)
```

From here the agent works autonomously, deciding when a search is needed, what to search for and how to synthesize the results.

Two options shape the run. `allowed_tools=["WebSearch"]` grants permission to use the built-in web search tool without asking for approval, and autonomous operation depends on that permission. Tools missing from the list still exist but need approval first. Read-only tools such as `Read` are the exception, since they are always allowed by default.

`setting_sources=[]` makes the run self-contained. Starting with claude-agent-sdk 0.2, the SDK otherwise picks up your user and project Claude Code settings, meaning CLAUDE.md, MCP servers and hooks, in the same way as the interactive CLI.